The operations engineer for a restaurant ordering app is writing the container settings for an EKS pod that translates menus with Claude. She needs the full list of values the pod must be given to sign in with its mounted token.

For Workload Identity Federation on the EKS projected-token path, the container sets five environment variables:

```yaml
env:
  - name: ANTHROPIC_IDENTITY_TOKEN_FILE
    value: /var/run/secrets/anthropic.com/token
  - name: ANTHROPIC_FEDERATION_RULE_ID
    value: fdrl_...
  - name: ANTHROPIC_ORGANIZATION_ID
    value: 00000000-0000-0000-0000-000000000000
  - name: ANTHROPIC_SERVICE_ACCOUNT_ID
    value: svac_...
  - name: ANTHROPIC_WORKSPACE_ID
    value: wrkspc_...
```

The first points to the service-account token projected with the audience `https://api.anthropic.com`. The others identify the federation rule that matches the token, the Anthropic organization, the Anthropic service account and the workspace. `ANTHROPIC_WORKSPACE_ID` is required when the federation rule covers multiple workspaces.